To gather telemetry from the agent harnesses it deploys and to act in those harnesses, both in real time, Uber has a product designed for the purpose. Uber's Chief Information Security Officer, Philip Martin, said in an Anthropic interview dated October 13, 2026 that the company had recently released it as open source. The product is called AI Detection and Response, abbreviated ADR.